Ingrid's monitoring script announced "router turned off" just after a colleague selected Claude's model router for the company's admins. The script reads a single boolean, and that is the flaw.

In the Claude Compliance API feed (`GET /v1/compliance/activities`), the `org_model_router_updated` activity covers the model router for unified Chat and Cowork. Its optional `enabled_for_admins` field says whether the router is now selected for the built-in Admin role. `enabled_for_owners` says the same for the built-in Owner and Primary Owner roles. When either is selected, `enabled` is false. Each field is null if the update did not change that selection, so null does not mean deselected. An excerpt of such a record looks like this:

```json
{
  "type": "org_model_router_updated",
  "enabled": false,
  "enabled_for_admins": true,
  "enabled_for_owners": null
}
```

Ingrid's script should check both fields before reporting the router as off.